**Q: Can a Claude Managed Agents agent produce spreadsheets and slide decks? And is there a cap on skills?**

It can, with prebuilt skills. Claude Managed Agents offers four of them, `xlsx`, `docx`, `pptx` and `pdf`, for jobs that produce those kinds of files. An agent that delivers a spreadsheet and a deck would get `xlsx` and `pptx` in its agent config, the reusable definition that holds tools, skills, model and system prompt. Your own custom skills are referenced by `skill_id`.

The cap is 500 skills per session, where a session is one run of the agent. Prebuilt and custom skills share that total, so a session using all four prebuilt skills has room for 496 custom ones.